After a week of testing the webhook-demo agent from anthropics/claude-quickstarts, a freelance developer wanted to reword its instructions. She worried that applying the change would leave her with a duplicate agent and a new setup to wire up.

It does not. She edits `agents/webhook-demo.md`, changing either the frontmatter (the agent's configuration) or the text below it (the system prompt), and runs the same command again from the `webhook-demo` directory:

```sh
ant apply .
```

This publishes a new version of the same agent, because `claude-lock.json` remembers which resources the files became. The quickstarts repository ignores that lock file, since every reader creates their own resources, but in a project of her own she should commit it.